**`needs confirmation` (MCP SDK status label)**

`needs confirmation` is a status label for issues in Model Context Protocol (MCP) SDK repositories. It marks an issue where it is unclear whether the issue is still relevant. The label is one of five status options, of which an issue gets one, and repositories must spell it exactly this way. It differs from `needs repro`, which concerns missing information for reproducing a problem rather than doubt about relevance.